An instructor's pedagogical values, the constraints they work under, and the profile of their students can be written down once and then used again. Claude Academy has a course that teaches educators to capture these three elements in a single reusable piece of writing. The result is called a teaching context document, and building it is a learning outcome of "AI Fluency for educators".